A translation-memory product has verified its AWS KMS key, but when the admin selects a workspace on the Claude Console's Data retention page, there is no field for choosing a key. The organization is on legacy zero data retention (Legacy ZDR).

That arrangement explains the missing field. In a Claude Platform organization with Legacy ZDR, the **Encryption key** setting for attaching a customer-managed encryption key (CMEK) appears only after **Standard data retention** is selected for the workspace. The admin selects the workspace, selects **Standard data retention**, picks the key under **Encryption key**, and clicks **Save**. One extra step follows for these organizations: clicking **Accept** on the data retention terms. As with any workspace, attaching the key can't be undone, and the key can't later be removed or replaced.